**Q: Besides grabbing audio, what else can a Zoom Meeting SDK bot on Linux do? I'm scoping a project and would like the feature picture.**

The `meeting-sdk/linux` skill in the partner-built Zoom plugin for Claude lists several key features beyond raw media capture. Inside the meeting, the Zoom Meeting SDK for Linux offers programmatic breakout room management, sending and receiving in-meeting chat, and recording control covering local, cloud and raw recording. For deployment, it runs headless with no GUI, which the skill recommends for Docker and server deployments, and there are pre-built Dockerfiles for CentOS and Ubuntu. A GLib event loop handles asynchronous callbacks, and PulseAudio virtual devices supply audio in headless environments.